**Q: Which Claude Code release brought Claude Opus 4.6, and did anything change about memory around then?**

Both arrived in Claude Code 2.1.32. Claude Code is Anthropic's agentic coding tool that runs in the terminal, and its changelog for 2.1.32 opens with the line "Claude Opus 4.6 is now available!" The same release changed how memories are handled inside the tool: starting with 2.1.32, Claude in Claude Code automatically records memories and recalls them as it works. The changelog lists the model's availability and the automatic memory behavior as two separate items, so version 2.1.32 is the release to remember for each of them.